# Troubleshooting: Claude Code 2.1.332 on Google Cloud's Agent Platform

These entries cover behavior that changed in Claude Code 2.1.332 (November 25, 2026) for people who run it through Google Cloud's Agent Platform.

**Symptom: `sonnet` gives a different model than before.**
The release repointed the `sonnet` model alias to Sonnet 5.5 on Agent Platform and on Microsoft Foundry, where `opus` also became Opus 5.5. A colleague on Amazon Bedrock sees no such move, because `sonnet` there stayed at Sonnet 4.5.

**Symptom: requests go to an unexpected region.**
From this version, `sonnet` requests and background requests on Agent Platform read their region from `VERTEX_REGION_CLAUDE_5_5_SONNET`. If only the `4_5` variable is set, they go to `CLOUD_ML_REGION` or `us-east5`. Set the new variable to choose the region:

```bash
export VERTEX_REGION_CLAUDE_5_5_SONNET="<your region>"
```

**Symptom: a session opens in auto mode although nobody chose it.**
Terminal and VS Code sessions that were moved to Sonnet 5 or 5.5 on Agent Platform, Bedrock Mantle or Foundry were changed to start in auto mode if no mode is set. Setting `disableAutoMode` to `"disable"` turns this off.

**Symptom: text relayed by a program during a turn is treated as the user's.**
A mid-turn message is one sent while a turn is still under way. Version 2.1.332 made such messages in the SDK and in `claude -p` count as the user's wherever feature flags aren't fetched, which includes clouds and setups with telemetry off. This applies from Opus 4.8 on. Mark text that is merely relayed with `isSynthetic: true`.